The job-search-setup skill belongs to Recruiter BFF, a job search plugin in the Claude marketplace. It sets up the user's job search, taking their resume as the starting point, and it builds the searches that every other Recruiter BFF skill reuses. The skill is used when the user says something like "set up my job search" or "help me start a job search."